**How `data/anthropic_summary_indexed_docs.json` is produced**

The file `data/anthropic_summary_indexed_docs.json` holds document chunks paired with short summaries, each two to three sentences long and written by Claude. The original text is preserved next to its summary, and the file is new rather than a rewrite of the input. It is the output of the summary-generation step in Anthropic's Claude Cookbook guide on retrieval augmented generation (RAG), published July 2, 2024, which begins by loading the original chunks and then summarizes them one at a time.